**Q: Sandboxes are running again after our self-hosted Claude Managed Agents database restore. When can apps reconnect, and what's this leftover `_upgraded` database?**

Test first. Start a session with an agent that isn't paused, and if it can run a command, start your applications again.

If you paused scheduled deployments, ask their creators to unpause the ones they still want. If you use the Files API, list the files whose contents are gone with `cma-server files audit`, run as the documentation in the new archive shows.

The database whose name ends in `_upgraded` still holds what clients wrote after the backup. Keep it while you need that data, and drop it once you don't.